**Q: `signing-key.pem` exists on my laptop, and our self-hosted Claude Managed Agents server runs in a cluster. Do I edit volume mounts like the Docker Compose people do?**

On Kubernetes, the agent identity signing key (the private key that signs the tokens naming each agent) reaches the server through a Secret and one chart value. First create the Secret in the `cma-server` namespace:

```bash
kubectl -n cma-server create secret generic cma-agent-identity --from-file=agent-identity/signing-key.pem
```

Next, open the server chart's values file and set `server.agentIdentity.secretName` to `cma-agent-identity`. The `docker-compose.yml` edits and the `chown` step belong to the Compose setup only. You still need the `agent_identity` section in the settings file before the server can use the key.